**Lost the access token for a linked customer? The fix depends on `offline_access`**

Replacing an access token for a Claude Platform Linked billing (beta) connection is simple when the customer granted a single scope. Have them approve your app once more with that scope, save the access token from the code exchange, and keep the connection ID you have, since it comes back unchanged. This shortcut fails for connections that also include `offline_access`, where the exchange for the same scopes answers `invalid_grant`. The shortcut belongs to connections holding `billing:attribution` alone.